`checkRetraction` is one of the six tools in Scholar Sidekick, a scholarly citation plugin listed in the Claude marketplace. It surfaces three kinds of notice attached to a work: retractions, corrections and expressions of concern. The data comes from Crossref / Retraction Watch. It is a single-citation check, unlike the plugin's resolve, format and export tools, which also accept batches.